Adding a workspace to an organization's telemetry destination is a POST to /v1/organizations/telemetry_destinations/{destination_id}/workspaces/{workspace_id}, and taking it off again is a DELETE on that path. Viewing the destination's workspaces is a GET on /v1/organizations/telemetry_destinations/{destination_id}/workspaces. The Anthropic Python SDK offers these as `add`, `remove` and `list` under `client.organization.telemetry_destinations.workspaces`. The bare `*` in the signatures below makes `destination_id` keyword-only for `add` and `remove`, whereas `list` accepts it as the first argument.

```python
client.organization.telemetry_destinations.workspaces.add(workspace_id, *, destination_id) -> TelemetryDestinationWorkspace
client.organization.telemetry_destinations.workspaces.remove(workspace_id, *, destination_id) -> DeletedTelemetryDestinationWorkspace
client.organization.telemetry_destinations.workspaces.list(destination_id, **params) -> SyncPageCursor[TelemetryDestinationWorkspace]
```